Credentials from a trusted organization, one whose keys and tokens you allow in your Claude Managed Agents (beta) sandboxes, bring that organization's rules with them. A call that sandbox code makes with them follows the trusted organization's data retention, encryption and region settings. The agent's own controls, namely its tool settings, approvals and budget, don't apply to the call.